**An old Claude model we used is missing from the models list. I assumed retired models get deleted from it?**

They are hidden by default, not deleted. Without a filter, the Claude API's List Models endpoint (`GET /v1/models`) returns models in the `active` and `deprecated` lifecycle stages. Retired ones show up only if you explicitly ask for `retired` through the optional `lifecycle[]` query parameter. That parameter takes up to 3 values, chosen from `active`, `deprecated` and `retired`, and the result includes models in any of the stages you list.

```bash
curl -G https://api.anthropic.com/v1/models \
    --data-urlencode 'lifecycle[]=retired' \
    -H 'anthropic-version: 2026-10-21' \
    -H "Authorization: Bearer $ANTHROPIC_API_KEY"
```

Send all three values to see every stage in one list.